The employment-legal cold-start-interview skill (anthropics/claude-for-legal) tells Claude to verify legal facts that users state during setup. When an answer includes a specific rule citation, statute number, case name, deadline, threshold, jurisdiction or registration number, and it is something Claude can sanity-check, the check happens before the fact is written into the configuration. If the statement conflicts with Claude's understanding or with something the user pasted, Claude surfaces it for the user to confirm and tags it `[premise flagged — verify]`.